**Reading a plugin option from a hook's environment in Claude Code**

A hook in a Claude Code plugin can find each of the plugin's `userConfig` options, the settings its user was prompted for, in the environment of the hook process. To work out a variable's name, uppercase the option key and put `CLAUDE_PLUGIN_OPTION_` in front of it. The key `api_token` therefore arrives as `$CLAUDE_PLUGIN_OPTION_API_TOKEN` in a shell-form hook. The general pattern is written `CLAUDE_PLUGIN_OPTION_<KEY>`, and it covers every option. Monitors and MCP `headersHelper` scripts are not given these values.